**Q: I've taught physics for years. What does Anthropic's lesson-plan skill count as real mathematical modeling, as opposed to kids plugging numbers into a formula?**

One of the grades 9–12 non-negotiables in the `k12-lesson-plan-creation` skill is that mathematical models are explanatory, not decorative. Its test is whether the student can link the math to a physical mechanism. In the skill's words, "An equation or graph that a student cannot connect to a physical mechanism is not modeling — it is calculation." Students must be able to explain two things: what each variable represents, and why the relationship takes the form it does. A student who gets the right number from an equation but cannot give those explanations has calculated rather than modeled.